Beatriz copies `/docs:pdf` from a teammate's notes into her Claude Code terminal, and it doesn't match anything in her menu. Her teammate added the server by hand, while Beatriz gets it as a claude.ai connector named Docs.

The command calls an MCP skill, a skill that an MCP server provides, named `<server>:<skill>`. Connector and plugin servers add a prefix to that name:

```text
claude_ai_Docs:pdf
plugin_my-plugin_docs:pdf
```

The first is the name in the terminal for a connector named Docs, so Beatriz types `/claude_ai_Docs:pdf`. The second is for a `docs` server from the plugin `my-plugin`. In the `<server>` part, spaces and punctuation other than `-` become `_`, so hyphens stay as they are. Typing `/` shows the names. MCP skills require Claude Code v2.1.331 or later, and connector skills require v2.1.347 or later.